**`POST /v1/organizations/plugins/{plugin_id}` belongs in every release run**

This Plugins API request (Claude Enterprise only) does more than switch versions. Whenever it succeeds with a `served_version_id`, it sets the plugin's pin through the API again and cancels any wait. The pin is what keeps the pipeline's uploads stored but unserved. A run with nothing to promote should therefore still send it, naming the wanted version even when members already have that version.

```http
POST /v1/organizations/plugins/{plugin_id}

{"served_version_id": "<the version ID your pipeline last set>"}
```

Take the ID from the pipeline's own records, because the plugin's current `served_version_id` might point to a version saved in claude.ai.